**Debugging a wrong answer from Claude Sonnet 4.6. Thinking is enabled through the OpenAI SDK, but I dumped the whole response object and see no reasoning. Did I miss a flag?**

No flag is missing. Claude's OpenAI SDK compatibility layer leaves Claude's thinking out of its responses, so even with `thinking` set to `{"type": "enabled", "budget_tokens": 2000}` on `claude-sonnet-4-6`, the reasoning isn't returned to you. The same omission applies to Claude 5 and later models, where thinking is on by default. To look at how the model approached the problem, send the prompt through the native Claude API, which can return summarized thinking. The native API is also the recommended route for the full Claude feature set, thinking included.